**What arguments does the TypeScript environment create call expect?**

Session creation in Claude Managed Agents wants an `environment_id` and I don't have one. I'd like restricted networking that still allows npm and my agent's MCP servers. Someone also mentioned a dated version string?

**Answer:** Call `client.beta.environments.create` with a `name` and a `config` object:

```ts
const env = await client.beta.environments.create({
  name: "my_env",
  config: {
    type: "cloud",
    networking: { type: "limited", allow_package_managers: true, allow_mcp_servers: true },
  },
});
```

The dated string is `managed-agents-2026-04-01`, and the SDK adds it automatically for this call. The `limited` policy denies network access by default. Setting `allow_package_managers: true` permits registries such as PyPI and npm, and `allow_mcp_servers: true` permits the agent's configured MCP server endpoints. Both flags default to `false`.